**Q: What does Claude Code inject into an Agent SDK conversation besides my prompts?**

It adds system reminders, which are context messages placed in the conversation rather than in the system prompt. Among those most likely to affect your agent are:

- **Project instructions**: the CLAUDE.md files loaded by your `settingSources` option.
- **Output style instructions**: the active output style's instructions, in the main conversation.
- **Attribution**: the `Co-Authored-By` commit trailer and the pull request footer, both from the `attribution` setting.
- **Hook output**: any text your hooks return as `additionalContext`.
- **Available skills**: the name and description of each skill Claude can call.
- **Available subagents**: the name and description of each subagent Claude can start.

Task list nudges and file-changed notes are delivered as system reminders too.